**Worked example: a morning of outreach upkeep with Reply.io MCP for Claude**

Suppose a user has connected Reply.io to Claude through the Reply.io MCP for Claude plugin and wants to tidy up their outreach.

The user begins with a sequence that has stopped sending and asks Claude to figure out why, which is one of the plugin's stated abilities. While in the sending setup, the user reviews mailboxes, warm-up, signatures and sending limits, all of which the plugin can manage. Its mailbox tools include `reply_connect_email_account_warmup` and `reply_bulk_tag_email_accounts`.

Next comes the inbox. The user reads the threads through Claude and replies to one of them; the tool list also has `reply_change_inbox_category`. One contact is marked as replied and another as opted out. A new company and a new contact are added, and that contact is enrolled in a sequence. For record keeping, the plugin lists `reply_add_contact_note`, `reply_add_account_note` and `reply_change_contact_owner`.

The user then updates the domain blacklist. Two blacklist tools are listed, `reply_add_blacklist_domains` and `reply_blacklist_contact`.

To finish, the user pulls sequence stats, compares performance across sequences, and pauses one; starting and archiving sequences are also supported. A finished task is closed, which matches the tool name `reply_complete_task`. Had the morning required it, the plugin would also have let the user set up tasks, automation triggers, call settings and CRM integrations.